**Getting 16kHz mono PCM audio from Zoom RTMS**

L16 (PCM) audio at 16kHz on a mono channel is the format that the Zoom plugin's RTMS examples request before sending sound to Deepgram, AssemblyAI or Whisper. Each of the three settings is written as the code `1`, so `sampleRate: 1` stands for 16kHz rather than a literal rate. For Deepgram, the mixed stream is requested too, through `dataOpt: 1`. All of these values go to the `setAudioParams` method of the `@zoom/rtms` client.

```javascript
client.setAudioParams({ codec: 1, sampleRate: 1, channel: 1 });
```